**Q: Does everyone have to update the text editor tool for Claude Sonnet 5.6, or just people on really old models?**

Among the seven starting models, only Claude Sonnet 4 has that step. Its checklist says to update the text editor and code execution tools, and it's also the only one that includes handling the context window stop reason. Earlier Sonnet models, such as Claude Sonnet 3.7, follow the Claude Sonnet 4 steps too.

Computer use is different. Whichever model you start from, even Claude Sonnet 5.5 or Claude Haiku 5.5, move to the computer use toolset if your Messages API code uses an earlier version of that tool.